**What happens if I never set `inference_geo` on my Managed Agents agent? I assumed it locks in whatever the default was on the day I created it.**

It isn't locked in at creation. In Claude Managed Agents, `inference_geo` is an optional field in the agent's `model` object that pins the geography serving model requests. When it is unset, each model request follows the workspace's default inference geo at the time that request is served. If the workspace default changes, requests served afterward follow the new default.

For a fixed geography, set a pin of `"us"` or `"global"` on a model that supports pinning:

```json
{"id": "claude-opus-5-6", "inference_geo": "global"}
```

An agent with that `model` object is pinned to `"global"` and doesn't depend on the workspace default.